`create`, `retrieve` and `results` are the three methods on `client.messages.batches` that carry a Claude Message Batch (a group of asynchronously processed Messages API requests) through its life in the TypeScript SDK, `@anthropic-ai/sdk`. The first submits the batch, the second is polled until `processing_status` equals `"ended"`, and the third yields the outcomes.

```typescript
import Anthropic from "@anthropic-ai/sdk";

const client = new Anthropic();

const messageBatch = await client.messages.batches.create({
  requests: [
    {
      custom_id: "request-1",
      params: {
        model: "claude-opus-5-6",
        max_tokens: 16000,
        messages: [{ role: "user", content: "Summarize climate change impacts" }],
      },
    },
  ],
});

while (true) {
  const batch = await client.messages.batches.retrieve(messageBatch.id);
  if (batch.processing_status === "ended") break;
  await new Promise((resolve) => setTimeout(resolve, 60_000));
}

for await (const result of await client.messages.batches.results(messageBatch.id)) {
  console.log(result.custom_id, result.result.type);
}
```